**I'm adapting some existing Claude OAuth request code for the sign-in feature. It sets `connection_type` and a couple of related fields. Should those stay?**

Remove them. Signing in with Claude (beta) makes no use of these three parameters, so its authorization requests should omit all of them:

- `connection_type`
- `connection_auth_target`
- `user_profile_id`

This applies whether you send a standard authorization request with a query string or a pushed authorization request with a body. Dropping `connection_type` has a visible effect as well. A request that has only sign-in scopes (`openid`, `email`, `profile`, `offline_access`) and no `connection_type` needs no organization, so the person isn't asked to pick one on the approval page.